A cloud platform engineer supports several automated assistants for different departments. He wants each one to have its own limited permissions, and he wants the rules to vary with the employee using it. The webinar "Claude on Google Cloud: Monitoring and Securing Agents at Scale", presented by Anthropic and Google Cloud, lists this among the things it teaches. It covers how to give each agent a scoped identity and how to enforce policies both per agent and per user. Three tools are named for the job: Agent Identity, Cloud IAM, and Agent Gateway. The topic belongs to the first of two questions the session poses for security and IT teams, namely how to enforce what an agent is allowed to do. The engineer can watch it on demand, as a pre-recorded rebroadcast of the June 24 session.